Button clicks and form submissions reach a Zoom chatbot's webhook handler under separate event names. To react to a user clicking a button, the handler looks for `interactive_message_actions`. To process a form that a user has submitted, it looks for `chat_message.submit`. Both mappings for the Zoom Chatbot API are given in the webhook events reference of the Team Chat skill, within the partner-built Zoom plugin in Anthropic's knowledge-work-plugins repository.